**`--allow-dangerously-skip-permissions` in Claude Code**

The `--allow-dangerously-skip-permissions` flag adds `bypassPermissions`, the mode that skips permission prompts, to the cycle of permission modes you step through with `Shift+Tab`. The session doesn't start in that mode.

```bash
claude --permission-mode default --allow-dangerously-skip-permissions
```

The flag has a side effect on plan mode. As long as `bypassPermissions` is in the cycle of an interactive terminal session, most edits and commands that Claude attempts in plan mode can run with no prompt, before you approve a plan.